`managedMcpServers` is a Claude Code setting through which an organization provides remote MCP (Model Context Protocol) servers to every user from managed settings, the settings the organization deploys. It requires Claude Code v2.1.259 or later. Users keep any servers they add themselves. They can turn off a provided server, but they can't edit it or remove it.